How much of Claude Managed Agents does the SDK cover on Amazon Bedrock, where the feature is in beta? It supports three resources: agents, sessions and memory stores. A developer who is unsure what to put in a request to one of them can look in the SDK itself, since every resource has parameter types of its own that list a request's fields. For creating an agent, the type to open is `BedrockAgentCreateParams`.